Say your Helm-installed MCP tunnel for Claude Enterprise is live under Argo CD and must start using the network's forward proxy. Disable automated sync first, and leave it off until the result is verified. Then merge the proxy address into `values.yaml`, putting it under an existing key like `tunnel` where the file has one. The address belongs in `tunnel.client.extraEnv` and `setup.extraEnv`, as `HTTPS_PROXY`:

```yaml
tunnel: {client: {extraEnv: [{name: HTTPS_PROXY, value: "http://proxy.example.corp:3128"}]}}
setup: {extraEnv: [{name: HTTPS_PROXY, value: "http://proxy.example.corp:3128"}]}
```